**Worked example: renaming a function across a codebase with Claude Code**

Priya has to rename a widely used logging function in a repository where it appears in many modules. She works through the job with Claude Code commands.

Since the change is large, she begins with `/plan`, which has Claude write a plan before the change is made. She then checks two settings. `/model` controls which model the session uses, and `/effort` controls how much reasoning that model applies.

The rename spans the codebase, which is the situation `/batch` is meant for. That command decomposes a large change into independent units and gives each one its own worktree to run in.

With the edits done, Priya reviews before shipping. `/diff` shows her what changed. Next she looks for correctness bugs in the current diff and has the findings applied:

```
/code-review --fix
```

Typing `/review` would have worked as well, because it is an alias for `/code-review`. Correctness is only one concern, so she also runs `/security-review`, which examines the diff for security vulnerabilities.

Had she wanted a multi-agent review, she could have run `/code-review ultra`, which performs one in the cloud. Later a teammate asks her to look over pull request 1234. Supplying a PR number makes `/code-review` review that pull request instead of her current diff:

```
/code-review high 1234
```